**Can I track changes to the word people use to trigger our Claude Code agent in Slack? One entry has it as an empty string and I can't tell if that's a bug.**

You can, and the empty string is meaningful. The trigger word is reported in `slack_alias` on the `ccr_agent_updated` activity, which you get from the Compliance API at `GET /v1/compliance/activities`. The value is the agent's Slack trigger word as it stands after the update. An empty value says that the agent responds to bare "@Claude" mentions. Don't confuse that with an entry that has no `slack_alias` at all: the field appears only when the update changed the trigger word, so its absence means the alias was left alone.